**Q: New to this plugin. How do I read the markup that policy-redraft produces?**

A: The `/regulatory-legal:policy-redraft` skill in Anthropic's claude-for-legal repository sets simple conventions. Deleted wording appears as `~~struck text~~`, and inserted wording appears in bold. Each change also carries an inline `[Change: ...]` comment explaining why it was made: the rule, the citation and the gap being closed. The skill's own example of such a comment is:

```
[Change: added biometric identifiers to the PII definition per COPPA 2025 amendments, 16 CFR 312.2 (effective Apr 22 2026) [verify]]
```

The `[verify]` at the end marks a detail drawn from model knowledge or an unverified source.